**Side-by-side reference: who applies for EFS, and from which organization**

The person who requests Enterprise Frontier Safeguards (EFS, in beta) needs different permissions on each platform. Three platforms use the Verification Portal, Anthropic's site for applying to programs.

| Platform | Access the applicant needs | When customers are served from a separate organization |
| --- | --- | --- |
| Claude Platform | The Organization Admin role in the applying organization, plus a sign-in with a work email address on the company's domain. An individual account can't apply. | Apply from the customer-serving organization, and link the internal one after approval. |
| Claude Platform on AWS | The Admin role in the Claude Console, chosen while signing in from the AWS Console. | Apply from the customer-serving organization, and contact the account team about the internal one. |
| Claude Models on Google Cloud (Anthropic managed) | `roles/claude.admin` on the Google Cloud project whose Claude organization applies. | Apply from the customer-serving organization, and contact the account team about the internal one. |

All three rows share one more requirement: the Organization Admin role in each organization already linked in the portal.

The internal organization calls for care everywhere. On Claude Platform, opening the portal from it before approval can block the later link. After approval, other Claude organizations can be linked as well. On the other two platforms, the account team is the route, in place of opening the portal from the internal organization.

Two further platforms grant access differently. Amazon Bedrock customers obtain EFS through AWS. Users of Claude Models on Google Cloud (Google managed) go through their Anthropic account team, and a company without one contacts the Anthropic sales team.